**The `wait` tool (`wait_20261101`) in the Claude beta Messages API**

`BetaWaitTool20261101` is a tool definition in the beta version of the Claude Messages API (`POST /v1/messages`). It gives the model something to call when one of its earlier tool calls is still running and there is no other work to do until that result arrives. The definition uses `wait_20261101` as its `type` and `wait` as its `name`, and `wait` is the name that appears in the model's `tool_use` blocks.

```json
{"type": "wait_20261101", "name": "wait"}
```